**Worked example: an afternoon with a GitHub watch in Claude Code**

Priya runs `/ship` on a GitHub repository. After the review, Claude begins a watch, its continuing work on the pull request from her session. Soon `/steward --tend` appears in the session without her typing it. Claude Code enters that line, or `Claude resuming /loop wakeup`, when Claude checks the pull request, so she keeps working.

Later the session shows `terminal prompts disabled`. Like `Cannot prompt because user interactivity has been disabled`, it means that git needed a sign-in for the remote and had no way to ask. She opens a second terminal in the checkout and, because the host is GitHub, runs `gh auth setup-git`. Git now uses her `gh` sign-in for all her GitHub repositories. The command ended the watch, so she types `/steward`. Had she named a `+botname` or a base branch earlier, she would repeat it.

Next comes `gh couldn't say where the pull request's head and base stand`, a sign that Claude Code refused one of Claude's pushes. She looks for the underlying error in her shell:

```shell
gh pr view
gh --version
```

The first command shows `gh`'s own error. The second matters because her Claude Code is older than v2.1.331, where a GitHub CLI older than 2.63 is one cause. Hers is older than 2.63, so she updates it and types `/steward` again.

Finally she reads `1 comment not read (no write access, or a bot that you haven't named)`. The link leads to a review bot's comment that Claude skipped. She agrees with it and tells Claude what to change. Adding the review bot would let Claude read its comments, and the same applies to a reviewer in a private bitbucket.org or Azure DevOps repository.